**Quota issues on Agent Platform**

A quota issue is one of the problems that can stop Claude Code from reaching Claude on Google Cloud's Agent Platform, where Google operates the Claude models as the Google managed service. The fix is on the Google Cloud side. Go to the Google Cloud Console and either check your current quotas or request a quota increase there.